**Worked example: planning a document pipeline in a Claude Managed Agents cloud sandbox**

A team wants an agent to collect supplier catalogs, extract their text, store the results and typeset a report. They use Claude Managed Agents (beta) with a `cloud` environment, whose Anthropic-managed container already holds a tool for each stage.

1. **Fetch and unpack.** `curl` or `wget` downloads the files, and `unzip` or `tar` opens archives. `jq` and `yq` read any JSON or YAML manifests.
2. **Extract text.** For PDFs that contain text, Poppler's `pdftotext` does the job. Scanned pages go through `pdftoppm` to become images and then through `tesseract` for optical character recognition. Its installed language data is English. `qpdf` handles further PDF processing, and ImageMagick's `convert` and `identify` manipulate and inspect images.
3. **Convert other formats.** Headless LibreOffice converts office documents, `pandoc` converts documents between formats, and `ffmpeg` processes audio or video.
4. **Search and clean.** `rg` (ripgrep) and `grep` find product lines, `sed` and `awk` reshape them, and `diff` compares two editions.
5. **Store.** SQLite is reachable through Python's `sqlite3` module. PostgreSQL 16 with `psql` and Redis 7 with `redis-cli` are alternatives, but the agent must start those servers because they are stopped by default.
6. **Typeset.** TeX Live supplies `pdflatex`, `xelatex` and `latexmk`.

The extraction scripts run with `python3`, which is Python 3.11. Versions 3.10, 3.12 and 3.13 have their own commands, such as `python3.12`, and pip, uv and Poetry are the available package managers.